"Your request contained something that isn't one of our keys," a parcel carrier's support desk tells the developer of a returns-label agent, pasting a string he has never seen.

That string is the opaque placeholder of a Claude Managed Agents (beta) `environment_variable` vault credential. The sandbox holds the placeholder, and the real secret replaces it at egress. Where substitution is disabled, the placeholder isn't replaced and isn't removed either, so the carrier receives it literally.

When the literal placeholder reaches a third party, there are two possible causes to check:

- The client put it in a location, `header` or `body`, that the credential's `injection_location` has disabled.
- The destination host falls outside the credential's `networking.allowed_hosts`.

If the key travels in the payload and `body` is off, updating the credential with `{"injection_location": {"body": true}}` enables substitution there. Otherwise, compare the carrier's hostname with the allowed list.